Half of the address is known. A community radio station's volunteer developer has the hostname that leads Claude to the private playlist server, but he cannot work out what belongs after the slash or who decides it.

On Claude Platform, the URL of a server behind an MCP tunnel (research preview; it connects a workspace to private Model Context Protocol servers) has two owners. The tunnel supplies the host, `<subdomain>.<your-tunnel-domain>`. The upstream MCP server, meaning the playlist server itself, determines the path, because Anthropic's proxy forwards the path untouched.

If the playlist server uses FastMCP's `streamable-http` transport, the path is `/mcp`, giving a `url` for the Messages API's `mcp_servers` array such as `https://playlist.<your-tunnel-domain>/mcp`. A server built another way might serve at `/` or at a custom path, so he should look it up in that server's documentation.